**Fast mode on the Claude API: status by model and product**

Fast mode is a Claude Platform feature that serves the same model with a faster inference configuration, delivering up to 2.5x higher output tokens per second at premium pricing. Its status is not uniform. A given combination of model, platform and API is either "available," in "research preview," or not listed at all.

Two products can request it. In the Messages API, the request carries `speed: "fast"`. In Managed Agents, the same `speed: "fast"` setting goes on the agent's model object.

On the Claude API, the Messages API offers fast mode as available for three models: Claude Fable 5.2, Claude Mythos 5.2 and Claude Opus 5.5. A fourth model, Claude Opus 5, has it in research preview.

The Managed Agents list on the Claude API is shorter. Claude Opus 5.5 is available and Claude Opus 5 is in research preview. Claude Fable 5.2 and Claude Mythos 5.2 appear only under the Messages API, so a developer who calls them at fast speed directly cannot assume the same for an agent.

| Model | Messages API | Managed Agents |
| --- | --- | --- |
| Claude Fable 5.2 | Available | Not listed |
| Claude Mythos 5.2 | Available | Not listed |
| Claude Opus 5.5 | Available | Available |
| Claude Opus 5 | Research preview | Research preview |

Research preview brings an extra step. A team that wants fast mode on Claude Opus 5 contacts its account manager to get access. Claude Opus 5.5 is the one model whose fast mode is marked available in both products on the Claude API.